**Why a Zoom bot has no MP4 after raw recording**

No finished MP4 appears on its own when a Zoom meeting bot records raw. What the bot gets is a flow of raw media, PCM for audio and YUV for video, and saving that data or post-processing it in a custom pipeline remains the developer's job. The meeting-bots guide of the partner-built Zoom plugin in anthropics/knowledge-work-plugins makes this point about the Meeting SDK method that switches the flow on, `StartRawRecording()`.